When Claude Desktop resumes a Claude Code session saved on an SSH host, certain options and environment variables keep the session on Amazon Bedrock and stop the engine from picking up a system prompt or tool definitions recorded in the session file. If they get lost on the way, Claude Desktop may not notice. A corporate launcher that supports `/resume` therefore has to forward all of them, with one exception: the credential that the launcher itself sets.